A market analyst at a furniture company starts a long investigation of competitor pricing in Claude Desktop. Halfway through the run, she thinks of a follow-up question about shipping costs. Her habit is to park such questions in a notes app and paste them in once the report has appeared, and she sometimes forgets.

The notes app is unnecessary on current builds. Claude Desktop v1.32885.1, released on 2026-08-18, added message queueing during Research. She types the shipping question and sends it while the Research run is still in progress. The app queues that message and sends it when the report is ready, so the follow-up goes out without her having to watch for the end of the run. The change was listed under General in the release notes for that version.